**My project has a folder literally named `[slug]` under `app`. How do I put that in a Claude Code sandbox path list? Do the brackets need escaping, and should I add `/**`?**

Type the directory name exactly as it appears on disk, `./app/[slug]`, whether you are allowing or blocking it in a `sandbox.filesystem` list. Skip the trailing `/**`, since the entry already includes everything under that directory. On macOS, Linux, and WSL2 alike, `app/[slug]` must exist at the moment the sandboxed command starts.

One side effect: in all lists on macOS, and in `denyRead` and `allowRead` on Linux and WSL2, those brackets also act as a pattern that matches one-character names such as `app/s` or `app/g`.